**Programmatic Tool Calling (PTC) versus sequential round trips**

Programmatic Tool Calling (PTC), used through the beta messages API of the Claude API, lets Claude write code that calls tools and processes large datasets inside the code execution environment. It targets a weakness of traditional tool calling, where dependent steps each need their own round trip through the model and each trip adds latency. In the team expense example of the Claude Cookbook (November 24, 2025), those steps were fetching the team members, then each person's expenses, then custom budgets for those who exceeded the standard limit.